If Code Review's automatic reviews stop appearing on GitHub pull requests after a team adopts Claude Approvals, check whether `.claude/approvals.yml` has reached the default branch. With that Claude Ship policy file in place, a pull request normally gets no automatic review unless a rule matching it names the classifier `claude/code_review`. Running the policy in observe mode, which reports decisions, has the same effect as enforcing it. Naming `claude/code_review` in a rule preserves the reviews. Claude Approvals is in public beta on Team and Enterprise plans.